Anthropic's Founder's Playbook separates two kinds of defensibility for a startup at the Scale stage. Compounding data network effects, in which usage produces feedback that improves the product and attracts more usage, make the product harder to replicate. User workflow lock-in, in which customers embed the product in how they actually work, makes the product harder to leave. The first concerns what a copycat can rebuild, and the second concerns whether an existing customer switches away.